**`managed-mcp.json` and `plugin.json` messages in Claude Code 2.1.326**

`managed-mcp.json`, when an administrator adds it during a Claude Code session, causes MCP servers to stop loading, and version 2.1.326 added a message that explains why. The release also covered `plugin.json`: if a malformed field in that file, such as `author` or `homepage`, is ignored, a note now says so in `/plugin` and in the output of `claude plugin list`.